# Troubleshooting: the Linked billing code exchange timed out

**Applies to:** Linked billing, a beta feature of Claude Platform OAuth apps on the Claude API.

**Symptom.** A customer approved your app, your back end posted the authorization code to `https://auth.claude.com/v1/oauth/token`, and no response came back in time. That response would have held the `connection_id` and the OAuth tokens.

**First step: send the same code again.** Codes are single-use, but this retry is safe. There are two outcomes:

- **Success.** The first try never reached the server and you are still within the code's 5 minutes. Store the response as usual.
- **`invalid_grant`.** This is what you get if the first try went through. The retry altered nothing, and you now need to find out whether a connection exists.

**Second step: check the link in the Claude Console.** A member with the Admin role can see whether the customer's profile shows **Linked** on your User profiles page; other roles don't see that status. A linked customer also appears under **Linked customers** on the app's **Overview** tab.

**Third step: recover.**

| State | Scopes you requested | Action |
| --- | --- | --- |
| Not linked | Any | Begin again with the pushed authorization request that starts the approval flow |
| Linked | `billing:attribution` only | Send the customer to approve again with the same scope; you receive the same connection ID and a new access token |
| Linked | `billing:attribution` with `offline_access` (which asks for a refresh token) | Unlink the customer and have them link again |

In both linked cases the extra step is needed because your back end never received the connection ID and tokens in the lost response.